Swipe, pinch and long-press are the gestures named when Anthropic's design plugin describes how a developer handoff should document user interaction. Gesture support sits beside three other items: what happens on a click or tap, the hover states, and the transitions and animations with their duration and easing. Together they are the interaction specifications of the `design-handoff` skill, found in the anthropics/knowledge-work-plugins repository on GitHub.